`compact-2026-09-04` is the beta for compaction on demand, which summarizes a Claude conversation on Amazon Bedrock. A request to the `bedrock-runtime` endpoint lists it in `betas` and adds `compaction={"type": "summarize"}`. This example uses the Anthropic Python SDK with Claude Opus 4.6:

```python
from anthropic import AnthropicBedrock

client = AnthropicBedrock(aws_region="us-west-2")

response = client.beta.messages.create(
    model="global.anthropic.claude-opus-4-6-v1",
    max_tokens=16000,
    betas=["compact-2026-09-04"],
    messages=[
        {"role": "user", "content": "Name the main entities for a recipe app."},
        {"role": "assistant", "content": "Recipe, Ingredient, and Step."},
        {"role": "user", "content": "Now suggest field names for Recipe."},
    ],
    compaction={"type": "summarize"},
)
print(f"Stop reason: {response.stop_reason}")
```

The matching install command is `pip install -U "anthropic[bedrock]<2"`.